When Claude discovers a tool on demand and its definition enters the context, the Claude API counts that definition as input tokens, just as it counts other tool definitions. No separate server tool meter tracks the searches themselves. A developer looking for a count of tool search tool calls in the response will therefore find no matching field under `usage.server_tool_use`.